To show an agent's final answer as a 20px paragraph in a Jupyter cell, the answer text is wrapped in a `<p>` tag and rendered as HTML. The Claude Cookbook's multi-document agents example for LlamaIndex in Python (March 2, 2024, LLM `claude-opus-5-5`) takes that text from `response.response`, where `response` is the object returned by `query_engine.query()`. The rendering itself is done by `HTML` and `display` from `IPython.display`.

```python
from IPython.display import HTML, display

response = query_engine.query("Who and when was Houston founded?")
display(HTML(f'<p style="font-size:20px">{response.response}</p>'))
```